**`iam/gcp-secret-manager-role.yaml`**

`gcp-secret-manager-role.yaml` is the file in the `iam/` directory of the self-hosted Claude Managed Agents archive that covers Google Cloud Secret Manager. Its comments contain the commands that grant the server access, so you read the file and run them. The file matters when the server's `secret_store` section has `type: gcp_secret_manager`. With that type, the server authenticates to Google Cloud just as it does for inference.

```yaml
secret_store:
  type: gcp_secret_manager
  project: my-project        # the project ID, not its number
  prefix: cma-server-prod--
```